An overnight job at an online bookstore uses Claude to write product blurbs, and nobody is awake to rerun a call that gives up. The team would like the .NET job to try a little more persistently before failing.

The Anthropic C# SDK exposes this as the `MaxRetries` property. By default the SDK retries certain errors, such as 429 and 5xx responses, up to two times. To raise that for every Claude API call the job makes, set it when constructing the client:

```csharp
using Anthropic;

AnthropicClient client = new() { MaxRetries = 3 };
```

If only one call deserves extra persistence, `WithOptions` applies the value to that call and leaves the original client as it was:

```csharp
var message = await client
    .WithOptions(options =>
        options with { MaxRetries = 3 }
    )
    .Messages.Create(parameters);
```

In that snippet, `parameters` is the `MessageCreateParams` for the blurb request.